What should a button report when its search finds nothing? A QA tester raises the question while checking two one-click email tasks and seeing one fail and the other succeed on an empty result.

Both outcomes follow the examples in the email-agent demo (anthropics/claude-agent-sdk-demos), where these tasks are TypeScript actions that return a `success` flag and a `message`. The CEO summary action has nothing to summarize without emails, and it returns early, before any AI call:

```typescript
if (emails.length === 0) {
  return {
    success: false,
    message: `No CEO weekly updates found in the last ${weeksBack} weeks`
  };
}
```

The action that labels urgent customer support emails handles the empty case differently. When no email matches its urgency rules, it returns `success: true` with the message "No urgent support emails found". The tester can therefore expect a failure result from the first and a success result from the second.